A real estate agent keeps years of listing photos, contracts and walkthrough videos scattered across her laptop. She wants Claude to find a recent walkthrough by its filename through a Model Context Protocol (MCP) server, and she worries that the lookup will drag on through every folder she owns.

MCP roots keep the search focused. Roots grant an MCP server access to specific files and folders on the local machine, and Claude looks only in those approved directories, which makes file discovery faster. If her walkthroughs folder is the granted root, the search area is that folder. In Claude Academy's example workflow, Claude calls `list_roots` to see which directories it can access, uses `read_dir` on them to find the file, and then hands the full path to the tool that does the work.